Anyone who wants to see how Anthropic's business development team uses Claude Cowork from week to week can watch those workflows in an on-demand session. The speakers are Taylre Duarte, Head of Global Sales Development at Anthropic, and John Albert of Anthropic's Sales Development group. The webinar's title is "Claude for Business Development Representatives".